`messageBatches.create`, `messageBatches.delete` and `messageBatches.cancel` each authorize one message batch route on Claude Models on Google Cloud (Anthropic managed):

```
messageBatches.create  POST /v1/messages/batches
messageBatches.delete  DELETE /v1/messages/batches/{message_batch_id}
messageBatches.cancel  POST /v1/messages/batches/{message_batch_id}/cancel
```

Of the three predefined IAM roles, `roles/claude.admin` and `roles/claude.user` hold these permissions. `roles/claude.viewer` holds none of them, so a viewer cannot create, delete or cancel a message batch.